Detecting a regression in a Claude Managed Agents agent, pinning a version and rolling back are taught, along with agent versioning itself, in the tutorial CMA_prompt_versioning_and_rollback. A different group of topics has its own notebook: using vaults to store credentials for each end user, working with MCP toolsets, using webhooks and managing the lifecycle of resources. That second tutorial among Anthropic's official cookbooks is CMA_operate_in_production.